A freight coordinator named Silvia Juarez handles bookings for several clients. Her daily questions are rarely about one box. She is asked about whole consignments, about which carriers are covered, and about what has already been submitted for tracking. She wants to know whether a container-tracking add-on goes that far.

The Terminal49 plugin for Claude has six tools besides its seven container tools. Two are named for shipments: `get_shipment_details` and `list_shipments`. The plugin also has `list_tracking_requests` and `get_supported_shipping_lines`, whose names match two items in its Claude marketplace description, tracking requests and supported shipping lines. The remaining two are `list_parties` and `search_docs`. With these six, Terminal49's tool list reaches 13 and extends past single containers to the shipment-level questions that fill Silvia's day.